**Q: Our coding assistant vendor emailed me an Anthropic application link last week. Can I still use it?**

Probably not. The link that a software vendor gives you to apply for zero data retention or Enterprise Frontier Safeguards (EFS, currently in beta) lasts about an hour. It opens the Verification Portal, which is Anthropic's site for applying to programs, and a week-old link is far past that window.

Ask the vendor for a new link once you are ready to apply. Most of the application's answers come from other teams, such as legal, finance, cloud admins, product and security, so collect those details first. Request the fresh link after that, so the hour doesn't run out while you wait on colleagues.